**Worked example: from a planning conversation to a shared Zoom whiteboard**

Suppose a project lead has spent a conversation with Claude going over notes from a planning meeting and wants the team to see the result in Zoom. Zoom Whiteboard for Claude, a plugin in the Claude marketplace, lets users create and manage AI-powered whiteboards in Zoom directly from Claude. Its tools map onto each stage of the job.

1. **Create the whiteboard.** The lead wants a record of the meeting, so the relevant tool is `create_a_whiteboard_for_meeting_summary`. It is one of three purpose-specific creation tools. Had the lead wanted to gather ideas, `create_a_whiteboard_for_brainstorming` would be the match, and for examining a strategy it would be `create_a_whiteboard_for_strategy_analysis`.
2. **Bring in the team.** Adding people corresponds to `add_collaborators_for_a_whiteboard`.
3. **Check who is on it.** The tool for retrieving the whiteboard's collaborators is `get_collaborators_of_a_whiteboard`.
4. **Make a change for one person.** Updating a collaborator is the job of `update_a_whiteboard_collaborator`.
5. **Remove someone who has left the project.** The fourth and last collaborator tool, `delete_a_whiteboard_collaborator`, covers this step.

The sequence reflects the benefit that the marketplace listing claims for the plugin. In the listing's account, turning Claude's insights and diagrams into visual whiteboards in Zoom streamlines a workflow and keeps a team aligned and productive.